An insurance-quote comparison site logs incoming notifications from its Claude agent in a tidy, pretty-printed form, and the developer has been passing that reformatted string to the verification step. He needs to know what the step actually expects.

For Claude Managed Agents webhooks (beta), the Anthropic Java SDK's `client.beta().webhooks().unwrap(...)` takes two inputs. The body must be the request body exactly as received, never re-serialized, so the pretty-printed copy is the wrong value. The headers come from a `Map<String, List<String>>`, wrapped in the SDK's `Headers` class.

```java
import com.anthropic.core.UnwrapWebhookParams;
import com.anthropic.core.http.Headers;

var webhookEvent = client.beta().webhooks().unwrap(UnwrapWebhookParams.builder()
    .body(rawBody) // as received
    .headers(Headers.builder().putAll(requestHeaders).build())
    .build());
```

He captures `rawBody` before any parsing and keeps the formatted version for logs only. The call checks signature and timestamp and returns the parsed event, or throws `AnthropicWebhookException`.